Two model vendors are being compared on speed for a train-travel app's delay explainer. The benchmark script, written with the OpenAI Python SDK, plots server processing time from one response header and labels each run with a version from another. For `claude-opus-5-6`, both series are missing from the chart.

Anthropic's OpenAI SDK compatibility layer suits this kind of comparison, since it is primarily intended for testing and comparing model capabilities, but it returns neither `openai-processing-ms` nor `openai-version`. The script has to tolerate their absence. Timing the call in the client gives a round-trip figure for both vendors, and the fully supported `model` field can label the run:

```python
import os
import time
from openai import OpenAI

client = OpenAI(
    api_key=os.environ.get("ANTHROPIC_API_KEY"),
    base_url="https://api.anthropic.com/v1/",
)
start = time.perf_counter()
response = client.chat.completions.create(
    model="claude-opus-5-6",
    messages=[{"role": "user", "content": "Explain a signal failure to passengers."}],
)
print(response.model, time.perf_counter() - start)
```